Someone who wants Claude to help decide on a surf spot and a time to go can look under the Travel and Trips categories of the Claude marketplace. One plugin filed there deals with four subjects: surf forecasts, tides, surf spots and surf schools. It comes from a developer called "system operator", and its name is Supersurf.